**One segment or several: Seedance 2.0 R2V in the QuickDesign CLI skill**

In the QuickDesign CLI skill (the `quickdesign` plugin in Anthropic's claude-plugins-community repository), the length of a spoken script changes the workflow and leaves the model the same. Seedance 2.0 R2V, for reference-to-video, is the default for UGC, promo and talking-avatar video. Seedance 2.0 I2V, for image-to-video, is a niche option reserved for explicit user opt-in, Kling 3 Pro is the budget alternative for loops and non-spoken b-roll, and Nano Banana 2 is the default for image edits and multi-reference product composition.

**Speech of 15 seconds or less.** One R2V call does the work, and a short script is no reason to drop to I2V. The prompt skeleton names `@Image1`, states the action, quotes the speech and adds "No music score. No subtitles or on-screen text."

```bash
quickdesign video generate --provider seedance \
  --reference-image ~/path/to/source.png \
  --aspect-ratio 9:16 --duration 12 --resolution 1080p \
  -o ~/output.mp4 --wait \
  -p '@Image1 in the same setting. <action>. He/She says: "..." No music score. No subtitles or on-screen text. Vertical 9:16 format.'
```

**Longer speech.** Beyond the 15-second cap on a single Seedance segment, the video is split, and the voice has to match across the parts. Segment 1 goes first, generated with native audio, and waits for the user's approval. Its soundtrack is then pulled out:

```bash
ffmpeg -y -i seg1.mp4 -vn -acodec libmp3lame -q:a 2 seg1-audio.mp3
```

Segments 2 to N are generated in parallel, and each of those calls carries `--reference-audio seg1-audio.mp3`.